On his company laptop, Chen placed a plugin in `~/.claude/skills/` with a proper `.claude-plugin/plugin.json`. Claude Code acts as if the folder doesn't exist. `claude plugin list` never prints it and shows no error, and `/plugin` in the session reports no error either.

A folder set up this way is a skills-directory plugin, which Claude Code normally loads at session start with no flag and no install step. The exception is when an administrator has blocked skills-directory plugins through managed settings.

Chen's combination of symptoms points to that exception: the plugin is in a skills directory, it is absent from `claude plugin list`, and neither that command nor `/plugin` shows an error. His next step is to check whether managed settings block skills-directory plugins, which is a question for his administrator.